**How to review an AI agent against five risk traits**

Anthropic's guide "Zero Trust for AI Agents" lists five traits of agentic systems that raise security considerations. A reviewer can take them in order and ask one question about each.

1. **Which operations run without a person?** Agents execute operations without human initiation or approval at each step. A research agent, for example, might run web searches, synthesize the information and deliver a report that no human has reviewed. The guide's warning is that a manipulated agent can cause harm at machine speed.
2. **Which tools can the agent call?** List the APIs, databases, file systems and external services that it interacts with. Include connections made through the Model Context Protocol (MCP), the protocol that standardizes how agents connect to these resources. Data theft, malicious code execution and sabotage are the outcomes that the guide attaches to a compromised MCP stack.
3. **Where does the agent decide for itself?** Note the places where it interprets instructions and chooses how to accomplish a goal.
4. **What does it remember?** Record the context that persists from one session to the next.
5. **Which other agents does it communicate with?** Map these trust relationships. According to the guide, they let an attacker compromise one agent and pivot through others, potentially reaching systems that the first target could not access directly.

The five questions correspond to autonomous execution, tool access, decision-making, context persistence and multi-agent coordination.